A DevOps contractor named Tomasz logs only HTTP status numbers from his provisioning jobs. One morning a job that tells Anthropic to trust a client's token issuer fails, and the log line says nothing beyond "403".

The job calls Create Federation Issuer in the Claude API (`POST /v1/organizations/federation_issuers`), which registers an OpenID Connect (OIDC) issuer for workload identity federation. When this endpoint fails with an error of its own, the specific code sits in the response body at `error.details.error_code`. For this endpoint the code is `sandbox_egress_restricted`, returned with status 403.

Tomasz changes the job to save the body to `response.json` and log the nested value:

```bash
jq -r '.error.details.error_code' response.json
```

The endpoint can also return the Claude API's general HTTP errors. It requires an OAuth access token with the `org:admin` scope and does not accept Admin API keys.